A developer who wants Claude's help to plan a piece of software, write it, debug it, and ship it is looking for a single Anthropic product that spans all of those stages. That product works wherever the developer codes, and its purpose is building software together with Claude. Its name is Claude Code.